**Q: Deployed srt to a colleague's Windows desktop with `runas`. No profile grant was applied. Why, and what's the fix?**

Anthropic Sandbox Runtime (srt), on Windows (alpha), applies the profile read grant, which lets sandboxed commands read a user's tool directories, only when the installing process runs as the person using the session it is in. No grant is applied when the install runs as another account on someone's desktop (an administrator's elevated prompt, `runas`), when it runs as a service account in a machine-wide deployment, or when the session's owner cannot be determined. `profileGrant.reason` in the install result says why.

Your colleague should run the install as themselves, or call `grantWindowsProfileRead({ srtWin })`, whose command-line form is `srt-win profile grant`.